To keep its first release small, a choir-program notes writer stores only the tokens when a concert hall links its Claude organization. The developer plans to pick up the link's identifier from a later renewal, once a disconnect feature exists.

That plan fails with Claude Platform OAuth (beta). For a `billing:attribution` connection, which bills the customer's organization, the token endpoint returns `connection_id` (for example `ocon_01HV9Z`) only on the `authorization_code` grant. Responses to the `refresh_token` grant leave it out. The app should save the ID as soon as it exchanges the code. That `ocon_` value is what the `connection_id` parameter of `https://auth.claude.com/v1/oauth/revoke` takes to end one connection. For halls linked without a saved ID, the same endpoint accepts `user_profile_id`, which ends all of the app's connections on that user profile.